Graphify's listing in the Claude Marketplace states: "Tools do not edit source files." The plugin connects Claude to a Graphify workspace so that it can explore indexed repositories, trace dependencies, assess change impact and recall repository knowledge. According to the listing, the plugin's tools leave the repository's source files unedited while doing this work.